**Questions and answers: building workflows on Tines 3B from Claude**

*What does the Tines 3B connector let a builder do?*
It puts Claude to work inside the builder's 3B tenant. Through conversation, Claude builds, runs, and ships workflows and manages the surrounding workspace, so apps, agents, and automations can be created, tested, and shipped without leaving Claude.

*Which stages of building are covered?*
Claude can create a workflow, then author and edit the steps that make it up. It can also checkpoint changes along the way and publish the result live.

*Can steps be tested before they ship?*
Yes. Claude can run code in a sandbox to test the steps.

*Does publishing always make a change live?*
No. It depends on the space that holds the workflow. In a git-synced space, meaning one connected to a repo, changes publish as a pull request to that repo instead of going live directly.

*What are some of the tool names?*
The connector's tool list includes `bash`, `commit_changes`, `create_workflow`, and `edit_file`, alongside tools for running workflows, connecting apps, administration, and reporting.

*Will Claude alter things without checking?*
Actions that change or delete data are flagged, and Claude asks the user before taking them. Read-only tools, by contrast, can run without confirmation on each call.